In the desktop app, the Agent SDK, or a `claude -p` run, plugin changes can be applied mid-session as long as Claude Code is v2.1.260 or newer and you enter the command yourself. Adding or removing a plugin MCP server is the exception, because in these sessions without an interactive terminal the connection change only takes effect once a new session starts. The command to use is `/reload-plugins`.